An auditor's request to a TRES Finance user usually touches one or more of four needs, each with a matching report. The wallet registry comes from Organization Wallets (`INTERNAL_ACCOUNTS`), the inventory of wallets and accounts. The full reconciliation package comes from Ledger Reconciliation. Movement in cost basis comes from Cost Basis Roll Forward, and movement in quantity from Asset Roll Forward. Which of them to combine depends on what was actually asked for. That account of typical auditor needs belongs to tres-report-advisor, a skill in the TRES Finance plugin for Claude Code.